**Does the pilot-to-production guide from Anthropic and Accenture apply the same human review to every AI output?**

It doesn't. "Deploying AI from pilot to production," which Anthropic wrote with Accenture, presents a four-tier oversight model that matches the human review to the risk of each output. The four tiers are named automated, sampled, reviewed, and advisory. For each tier, the guide supplies example tasks and a review cadence, meaning how often review takes place. Anthropic listed this oversight model among the guide's contents in the article it published on September 14, 2026.